**Q: Am I reading it correctly that the sample code-standards skill in plugin-dev only demands usage examples for public functions, not for all functions?**

Yes. In the `code-standards` skill of the made-up `code-quality` plugin, from the plugin-dev plugin in anthropics/claude-plugins-official, every function must document its purpose, its parameters with their types, and its return value with its type. Example usage is the fourth item, and it applies to public functions.

Modules have a separate list. Every module must document its purpose, give an overview of its public API, include usage examples and state its dependencies. The usage examples for modules carry no "public only" condition; the skill requires them of every module.